**When the request still has gaps**

Hannah runs a small online shop and wants a wishlist feature added to its code. She knows roughly what customers should see, but she suspects there are decisions she hasn't considered, and she would like to be asked instead of having Claude Code guess.

Plan Mode suits her situation. It is the Claude Code mode in which Claude researches a request without editing source files. As it investigates, Claude asks clarifying questions, which gives Hannah the chance to fill in what she left open. It then returns a detailed plan that it can execute. She turns the mode on by pressing Shift + Tab until the status bar shows plan mode on, describes the wishlist, answers the questions, and reads the resulting plan.